# How to Add an Interactive Component to the Email Agent Demo

The email agent demo in anthropics/claude-agent-sdk-demos lets a React component, written in TypeScript, display stored UI state and trigger backend actions.

**1. Design the state.** Define an interface, keep it flat rather than deeply nested, and supply sensible defaults as the initial state.

```typescript
import type { UIStateTemplate } from '../types';

interface MyState {
  items: Array<{ id: string; name: string }>;
  count: number;
}

export const config: UIStateTemplate<MyState> = {
  id: 'my_state',
  name: 'My State',
  description: 'A list of items and their count',
  initialState: { items: [], count: 0 }
};
```

**2. Write the component.** `ComponentProps<T>` supplies `state`, the current data typed as `T`, and `onAction`, which takes an `actionId` string and a `params` record and returns nothing.

```typescript
export const MyComponent: React.FC<ComponentProps<MyState>> = ({ state, onAction }) => (
  <div>
    <div>Count: {state.count}</div>
    <button onClick={() => onAction('update_my_state', { name: 'Example' })}>
      Add
    </button>
  </div>
);
```

**3. Register it.** Add it to `ComponentRegistry.ts`. For a real component, choose an ID that is descriptive and unique.

```typescript
const componentRegistry = {
  'my_component': MyComponent,
};
```

**4. Write the action.** The action whose `id` is `update_my_state` should replace the whole state object on every update, put its state operations inside try-catch, and call `context.log()` for debugging output. It returns the component to render:

```typescript
components: [{
  instanceId: `comp_${Date.now()}`,
  componentId: 'my_component',
  stateId
}]
```

**5. If nothing renders.** Confirm the registration from step 3, look at the browser console for errors, and check that `componentId` in the action is identical to the registry key.